The JWT header of a Claude Managed Agents workload authorization grant (beta, by request) feeds the signature and type checks:

```json
{
  "alg": "ES256",
  "typ": "oauth-wag+jwt",
  "kid": "key-..."
}
```

`kid` identifies the issuer's key that verifies the signature. `alg` has to equal the `alg` of that key, which is currently `ES256`, and an authorization server must never accept `none` or an HMAC algorithm. `typ` has to be `oauth-wag+jwt`.